**Q: Long-running agent, Claude Sonnet 4.5 to Claude Sonnet 5.6. We drop tools mid-run and wipe old tool results. What needs checking?**

Both habits have a migration step, whichever model you start from. To remove tools mid-conversation on Claude Sonnet 5.6, use `tool_removal` blocks. For agents that clear tool results, test them on the new model.

Code from Claude Sonnet 4.5, Sonnet 4, or Haiku 4.5 has two extra tasks. Check how it parses tool input, and remove beta headers that Claude Sonnet 5.6 doesn't need, such as `context-1m-2025-08-07` and `interleaved-thinking-2025-05-14`. Replace `fine-grained-tool-streaming-2025-05-14` with `eager_input_streaming: true` on each user-defined tool that needs it.